**After I set `CLAUDE_CODE_SUBPROCESS_ENV_SCRUB=1` on my Linux box, Claude Code's `pgrep` can't find my dev server and `kill` can't reach it. Why?**

You're seeing a side effect of the scrub on Linux. Besides removing credentials from subprocess environments, it puts Bash subprocesses in an isolated PID namespace, meaning a separate view of process IDs. The purpose is to keep those commands from reading host processes' environments through `/proc`. The cost is that `ps`, `pgrep` and `kill` can neither see nor signal host processes.

There's a second effect to know about. On Linux and WSL2, enabling the scrub can also switch off the sandbox's list of credentials that are hidden by default.